Sprint planning at a bike-rental startup stalls on one ticket: the support chatbot is moving from the `anthropic` Python SDK 0.x to 1.x, someone heard that header handling changed, and the estimate assumes that every custom header must be rewritten.

The real job is far smaller. In 1.x header names are matched case-insensitively, so a later entry replaces an earlier one of the same name, and most projects have nothing to edit. The team scans its uses of `default_headers`, `extra_headers`, `with_options(default_headers=...)` and `ANTHROPIC_CUSTOM_HEADERS` for two patterns and fixes only those:

- One header name written in two casings where the code counted on both lines being sent. It should send a single comma-joined value instead.
- A header value of type `bytes`, which raises an error on 1.x. Calling `.decode()` on it resolves that.

Every other header stays as written.